**Checking a helper agent's structured answer before it is accepted**

Devin builds an invoice-sorting agent that hands work to subagents, the helper agents a main agent starts. He wants to inspect each helper's structured result and reject bad ones. His check ran when a helper stopped, worked on one release, and quit working on the next.

In the Claude Agent SDK for TypeScript, version 0.3.353 let `SubagentStop` hooks block structured output or read it in `last_assistant_message`. Version 0.3.354 reverted that ability, so a `SubagentStop` hook is no longer the place for this check.

The replacement is a `PreToolUse` hook on `StructuredOutput`. Devin moves his validation logic out of the `SubagentStop` hook and registers it as a `PreToolUse` hook for `StructuredOutput`. Any code written against the 0.3.353 behavior needs the same move when it upgrades to 0.3.354.